A developer at a restaurant conglomerate is building a page that explains what each team may do in Claude Enterprise. Most lookups succeed, but a few permission sets come back "not found" even though a team clearly references them.

In the Admin API, a group's `role_ids` field lists the IDs of the custom roles attached to it. To turn an ID into a name and permissions, he calls the custom role endpoints `GET /v1/organizations/rbac_roles/{rbac_role_id}` and `GET /v1/organizations/rbac_roles/{rbac_role_id}/permissions`.

The 404s have a structural cause. Groups are shared across the parent organization, while every organization has a role catalog of its own. When he fetches a role that belongs to a different organization under the same parent, the API returns 404 for his key. The page should catch that status and show the unresolved ID, so that one such role doesn't stop the whole report.